**Finding out which part of an agent team spent the money**

Attributing spend inside a multiagent run needs no client-side pricing. The Managed Agents beta API keeps a running total of usage for every thread in a session and prices those tokens on the server at public list rates. That figure is exposed as `usage.list_cost`, and the session reports a field of the same name alongside the per-thread ones. A Python SDK example that collects the thread-level values:

```python
threads = list(client.beta.sessions.threads.list(session_id, betas=BETAS))
thread_costs = [t.usage.list_cost for t in threads]
```